Learners who want their progress checked as they study the Claude API meet a quiz at the end of most modules and a Final Assessment at the close, which makes eight quizzes altogether. The modules on RAG and Agentic Search and on Anthropic apps list no quiz of their own. After the Final Assessment, the outline shows a completion badge. This structure belongs to "Building with the Claude API" on Claude Academy.